Round three of tuning a Claude-powered subtitle translator lifted the studied cases more than round two did, yet round two scored higher on the cases nobody had opened. The developer has to keep one of them.

Under the default train/test split for eval hill-climbing, round two wins. Train is the slice whose transcripts the analyzer reads each round; the analyzer is the step that studies transcripts and proposes changes. Test is everything else. Both slices are scored every round, but the analyzer never opens test transcripts. Because the analyzer by design fixes the specific cases it sees, the reported score has to come from cases it never read. The test score therefore picks the winning round and serves as the headline. Round three's better train result describes the process, and the subtitle developer reports the test change against the starting point.